`oid` and `tid` are the two claims that an Anthropic federation rule checks for an Azure managed identity calling the Claude API. In the Microsoft Entra token, `oid` holds the identity's object ID and `tid` holds the tenant ID. Both go under `claims` in the rule's `match` block, next to `audience`, which for v2.0 tokens is the audience app registration's client ID.

```json
{
  "match": {
    "audience": "<APP_ID>",
    "claims": {
      "oid": "9f8e7d6c-1a2b-3c4d-5e6f-...",
      "tid": "<TENANT_ID>"
    }
  }
}
```

Matching tightly on `oid` restricts which identities are able to exchange a token.